**What should our setup job log when an EFS storage call is rejected?**

*I'm writing error handling around our bucket registration job. Some steps use the `ant` CLI and some use an SDK. Which field should on-call look at?*

Point them to `error.details.error_code` in the response body. That's where to look when the Admin API refuses a customer-owned storage request for Enterprise Frontier Safeguards (EFS, in beta).

Both tools expose the body. The `ant` CLI prints the whole response body on a refusal. In the Anthropic SDKs, such as Python, TypeScript, and C#, the call fails with an error whose text contains the whole response body. Log the full CLI output and the full error text without truncating, so the code stays visible.